**The nda-review skill: purpose and design**

Anthropic's claude-for-legal GitHub repository contains the Commercial Counsel plugin, whose folder is `commercial-legal`. One of its components is nda-review, a reference skill that triages inbound non-disclosure agreements (NDAs) quickly into three categories: GREEN, YELLOW and RED. It is built so that sales and business development staff can self-serve before contacting legal, and so that a team spends lawyer time only on the agreements that need it.

Users do not call the skill directly. Its frontmatter includes these fields:

```yaml
name: nda-review
user-invocable: false
```

Instead, the `/commercial-legal:review` command loads it when an NDA is detected.

The skill states its premise in two short sentences: "Most inbound NDAs are fine. A few have landmines." It aims to separate the two groups in under a minute, leaving legal to read only the ones that matter. Each color corresponds to a goal. An NDA rated GREEN should need nothing more than a signature. One rated YELLOW needs a lawyer to look at one or two specific things. A RED rating halts the agreement before anyone wastes time on it.

The skill does not decide on its own which contract terms lead to which color. It ships without default positions on NDA terms, and the reason it gives is that the law, the market and each team's risk tolerance vary too much for hardcoded defaults to be safe. The positions come from the playbook of the team that uses it.